**A long system prompt after a lunch break: getting it cached again with Claude**

Someone leaves a chat open for half an hour, and the long system prompt goes unused well past 5 minutes, so the prompt cache may have dropped it. When the person returns, the first request should write it back. That happens if the system block still carries its breakpoint, shown here for the Python SDK:

```python
system=[
    {
        "type": "text",
        "text": "...long system prompt",
        "cache_control": {"type": "ephemeral"},
    }
]
```

Multi-turn prompt caching in the Claude Messages API keeps `cache_control` on the system message for this reason.